One agent can work with Excel files using Anthropic's `xlsx` skill and also follow a skill that your organization built, here `skill_abc123` from the Skills API. In Claude Managed Agents (beta), both are listed when the agent is defined. Python code supplies the settings as keyword arguments, while TypeScript wraps them in a single object and awaits the result. Either way the call is `client.beta.agents.create`, shown in TypeScript with the `claude-opus-5-6` model:

```ts
const agent = await client.beta.agents.create(
  {
    name: "Financial Agent",
    model: "claude-opus-5-6",
    system: "You are a financial analysis agent.",
    skills: [
      { type: "anthropic", skill_id: "xlsx" },
      { type: "custom", skill_id: "skill_abc123", version: "latest" },
    ],
  }
);
```